**When a top-level `cache_control` field is rejected**

A request to Claude that works on one model or platform can be refused on another because it carries `cache_control` at the request's top level. The remedy is to remove that field and put markers on content blocks, for instance on the last content block of the latest turn. One cause of such a rejection is that the target model or platform lacks automatic caching, the feature that the top-level field turns on.

```json
{"role": "user", "content": [
  {"type": "text", "text": "Latest turn", "cache_control": {"type": "ephemeral"}}
]}
```